**`TOKEN_VERIFIER` and `verify_token`**

`TOKEN_VERIFIER` is an object that the developer supplies to Anthropic's Python sample of an MCP server that receives file uploads from Claude (`mcp` 2.3.0, experimental extension `io.modelcontextprotocol/files`). It has an async method, `verify_token`. The method returns `None` for a token that is invalid, expired, or issued for another server, and it returns an `AccessToken` for a valid one. Server code reads that token with `get_access_token()`. Keep the object in the server along with `AUTH`, the `AuthSettings` value, or a call with no token reaches the tool.

```python
from mcp.server.auth.middleware.auth_context import get_access_token
```